**`disallowedTools` and prompt-based stop hooks (Claude Code 2.0.30)**

`disallowedTools` is a field in custom agent definitions that Claude Code added in version 2.0.30 for explicit tool blocking. Prompt-based stop hooks were added in the same version. Those hooks were extended later: Claude Code 2.0.41 gave them a `model` parameter that lets users specify a custom model for hook evaluation.